Hostnames without a dot no longer resolve after a Docker Compose deployment of self-hosted Claude Managed Agents moves past 0.17.0. For most outside hosts, switch to the fully qualified name. Renaming is the wrong fix when a name like `proxy` is part of a vault credential, an `issuer_url`, or a URL in use by an existing session, since credentials and tokens rely on it. For those, edit `docker-compose.yml` and give `cma-server`, plus any `cma-egress` service, an `extra_hosts` entry that maps the name to its address.